**An error that MCP tunnel setup won't catch**

If the domain entered for a Claude Enterprise MCP tunnel is wrong, the setup component can't detect it. The safeguard is a manual one: an Owner (Owner or Primary Owner) compares the deployment's ID and domain with what the tunnel's page shows. A correct ID starts with `tnl_`, and a domain has a shape like `abc123.tunnel.anthropic.com`. Another install of the same tunnel carries that same ID and domain. Helm keeps them in `values.yaml`, and Docker Compose keeps them in `.env` as `TUNNEL_ID` and `TUNNEL_DOMAIN`.